**The `admins` path in the Zoom Team Chat API**

`/chat/users/{userId}/channels/{channelId}/admins` is the account-level path of the Zoom Team Chat API for channel administrators. A GET lists the administrators, a POST promotes channel members to administrators, and a DELETE batch demotes administrators. The Team Chat reference in the partner-built Zoom plugin (anthropics/knowledge-work-plugins) names the operations like this:

```
GET    /chat/users/{userId}/channels/{channelId}/admins   listChannelAdministrators
POST   /chat/users/{userId}/channels/{channelId}/admins   promoteChannelMembersAsAdmin
DELETE /chat/users/{userId}/channels/{channelId}/admins   batchDemoteChannelAdministrators
```